**Worked example: a small team gets its Claude Console organization ready for the Claude API**

Priya leads development at a company that sells scheduling software. On Monday she creates an organization in Claude Console and tells her colleague Tomas that he can begin building with the Claude API.

Tomas points out that a step is missing. A newly created organization cannot use the API until its account has been funded with usage credits, the credits that an organization buys and holds in its balance. Priya had treated creating the organization as the whole setup, so she goes back to finish it.

The funding process asks for information before it asks for money. Priya first fills out additional details about the company and about its use case, which is drafting appointment reminders. Next she enters payment details, and then she funds the account. With usage credits purchased, Tomas starts his work with the API.

Later in the week, the finance manager asks whether the company could receive a monthly invoice. Tomas adds that he would like to know about custom rate limits, and Priya wants hands-on support during the launch. All three requests lead to the same action: monthly invoicing, custom rate limits and hands-on support are the needs for which an organization contacts Anthropic for further information. Priya collects the three questions and contacts Anthropic with them.